**Describing data that may not exist**

Lena, a release engineer, is defining the JSON she wants from an agent that collects TODO comments and their git blame details. Authorship can't always be found, and she was about to invent a placeholder string such as "unknown" for those cases.

With structured outputs in the Claude Agent SDK, no placeholder is needed. A field becomes optional when it's listed under `properties` in the JSON Schema but left out of the `required` array. The agent fills in what it can find and omits the rest. Because git blame information might not be available for all files, Lena's TypeScript schema for each item keeps `author` and `date` optional:

```typescript
const todoItem = {
  type: "object",
  properties: {
    text: { type: "string" },
    file: { type: "string" },
    line: { type: "number" },
    author: { type: "string" },
    date: { type: "string" }
  },
  required: ["text", "file", "line"]
};
```

Her code then checks that `author` is present before using it.